# Claude for sales: an overview of the offering

Anthropic's "Claude for sales" solutions page carries the headline "More pipeline, less prep work." Its premise is that Claude handles the tedious work behind every deal, leaving sales teams more time with customers. Anthropic describes two beneficiaries: sales reps, who get time back every week for customers and for closing deals, and managers, who get a forecast they can defend.

**Output.** According to Anthropic, Claude returns account briefs, proposal decks in the team's own template, and Friday forecasts. These arrive ready for review, with citations linked to their sources.

**Input.** Claude connects to a team's revenue stack, meaning the tools that hold its deal data. Anthropic names Salesforce, HubSpot, Gong, Fireflies, Clay, ZoomInfo, Apollo, Outreach and Docusign as examples, along with email and calendar. The stated purpose is to spare users from copy-pasting, switching tabs or re-explaining context. The two CRM (customer relationship management) links have named routes: Salesforce through Salesforce's connector, and HubSpot through the HubSpot connector.

**Controls.** Anthropic says Claude comes with enterprise security and full audit trails. It also says Claude does not train on customer data by default on Team and Enterprise plans.

**Custom builds.** Developers can embed Claude in a sales platform or product through the API and Agent SDK. MCP links Claude to CRM, engagement and conversation-intelligence workflows. Specialized subagents can run work in parallel on tasks like account enrichment, call scoring and outreach drafting. For deployment, agents can run in sandboxed containers with credential isolation, network controls and audit logging supported by the SDK.